**SlidesGPT: Questions and Answers**

*What is SlidesGPT?*
It is a plugin that appears in the Claude marketplace and can be added to Claude. Its job is generating presentations and slides with AI, with export to PowerPoint as the headline output.

*Can it help plan a presentation?*
Its marketplace listing says so. One of the available features is generating a structure and outline for a presentation.

*Does the user have a say in how the slides look?*
Choosing layouts and themes is among the features that the SlidesGPT listing names.

*How is slide content revised?*
The listing states that slide content can be refined in a chat-based conversation.

*Which formats can a finished presentation be saved in?*
Three are named outright in the listing: PowerPoint, Google Slides and PDF. The list of export and download options ends with "and more," and the additional formats are not spelled out there.

*Which tools come with the plugin?*
The "Tools" part of the SlidesGPT marketplace page has two entries, `create_slides` and `apply_theme`.

*Is the published feature list complete?*
The listing introduces it with the words "Available features include," and then names outlining, layout and theme selection, chat-based refinement, and export and download.